Rodrigue Schäfer, Vice President of Platform at Delivery Hero, was set to expand the team behind Herogen, according to the Claude customer story about the company. Herogen is Delivery Hero's autonomous software delivery agent: it takes tasks assigned through Jira, writes the code, runs and iterates on tests, and submits a pull request, which is a proposed code change for review. Along with growing the team, Schäfer planned to raise the year-end ambitions for Herogen significantly.